**Q: We've always tagged releases as plain `v2.1.0`. Is that the format Claude Code expects for plugin releases?**

It isn't. A Claude Code plugin release tag carries the plugin's name as a prefix, in the form `<plugin-name>--v<version>`. For version 2.1.0 of a plugin called `secrets-vault`, the tag is:

```
secrets-vault--v2.1.0
```

The `<version>` part should match the `version` field in `plugin.json` at the commit you're tagging. The prefix exists so that a single marketplace repository can host several plugins, each with its own independent version history. These tags are what other plugins' version constraints, such as `~2.1.0`, resolve against. Running `claude plugin tag` from the plugin directory builds the name from the manifest for you.